Sanitize tab URLs yourself, and leave the escaping of tab titles to the Claude API. That split applies when your application reports tabs for the browser use tool (`browser_toolset_20260801`). A page supplies both values and can use them for prompt injection. The URL reaches Claude exactly as sent, while a title gets its double quotes and backslashes escaped during rendering, so escaping it beforehand doubles the escapes. You can still shorten or discard titles that look suspicious before filling the `tabs` array of the `browser_state` block.